Which credentials and address should a deployment pipeline use when it sets up Claude trace forwarding through AWS? An insurance-claims intake team running on Claude Platform on AWS faced that question while replacing manual setup with code.

Trace forwarding is configured as a telemetry destination, which names an observability platform's OTLP endpoint and its credentials. On Claude Platform on AWS, Admin API requests that manage destinations are signed with AWS credentials and sent to this address, with the Region filled in:

```
https://aws-external-anthropic.{region}.api.aws
```

The IAM policy determines who can manage destinations, so the pipeline's identity needs permission there. One limit affects which workspaces the pipeline can name: a request can include only the workspaces of the team's AWS account in the Region that the request goes to. A workspace in another Region can't be part of that request.